In a monorepo, a platform engineer scanned one service's subfolder. The scan changed into that folder, then halted, and her session is now back at the top of the repository.

The continue-scan recipe of the Claude Security plugin for Claude Code covers this. If the original scan ran a `cd` into its `scanRoot`, the scan's root folder, and the working folder now lies above that root, Claude runs that `cd` again. It does so as a Bash call of its own, before the git check of the scanned commit, and runs the `cd` back before any later stop.

An exception applies if a `.claude/workflows` or `.claude/output-styles` entry, or a `.claude` that is a link, now stands in that root or a folder between. Claude then names it, says the command can go on here only once it is gone, and stops.